With one afternoon to gather everything his startup has written about how it should sound, a marketing operations analyst wants to begin with the search that reaches furthest. The search-strategies reference in the discover-brand skill of Tribe AI's Brand Voice plugin for Claude Cowork points to Notion. It labels Notion the "Primary Discovery Engine" and calls it "the most valuable single search endpoint." The reason is federation, meaning that one query runs across other tools linked to Notion: Notion AI Search federates across connected sources, listed as Google Drive, SharePoint, OneDrive, Slack, Jira and Teams. A query such as "brand guidelines" in Notion AI Search can therefore return results from several platforms at once. That reach depends on those tools being connected to Notion.